**`limit`, `page` and `next_page` on List Academy Enrollments**

`limit`, `page` and `next_page` control pagination on List Academy Enrollments, the beta Claude API endpoint that lists members' Claude Academy course progress. The `limit` query parameter sets the items per page, defaults to `20`, and ranges from `1` to `1000`. The response field `next_page` is a string token or null. The `page` query parameter, 1 to 1024 characters long, takes that token to fetch the following page. Only Claude Enterprise organizations without HIPAA readiness enabled can call the endpoint; Claude Platform (Claude Console) organizations cannot.

```bash
curl "https://api.anthropic.com/v1/organizations/academy/enrollments?limit=100" \
    -H 'anthropic-version: 2026-10-21' \
    -H "Authorization: Bearer $ANTHROPIC_API_KEY"
```